**My collector receives Claude Code metrics fine, but I never see events like prompts or tool results. I only set `OTEL_METRICS_EXPORTER`. Isn't that enough?**

No. Claude Code sends its telemetry events through OpenTelemetry logs/events, and it exports them when the `OTEL_LOGS_EXPORTER` environment variable is configured. The metrics exporter setting covers metrics only. The logs exporter accepts `otlp`, `console` or `none`:

```bash
export CLAUDE_CODE_ENABLE_TELEMETRY=1
export OTEL_LOGS_EXPORTER=otlp
export OTEL_EXPORTER_OTLP_PROTOCOL=grpc
export OTEL_EXPORTER_OTLP_ENDPOINT=http://localhost:4317
claude
```

To confirm that events are flowing, submit a prompt and look in your backend for the `claude_code.user_prompt` event.